**Keeping push subscription state separate in MCP**

Every push subscription to Model Context Protocol (MCP) events has state of its own: arguments, a cursor, `maxAgeMs`, a confirmation, a gap signal, a heartbeat cursor and a termination error. Sharing one stream among several would bring back per-entry error routing and partial failure, and changing the set would mean reopening a stream that other notifications use. The Tasks extension does share, sending `notifications/tasks` through a `taskIds` field in the `subscriptions/listen` filter. The Events extension, per SEP-3415 (2026-10-05), instead gives each push subscription its own `events/stream` request.